When a Security posture attestation ends automatically, the resulting `lapsed` activity in the Compliance API Activity Feed still carries the attestation's `status`. A detection rule that checked only for `accepted_risk` or `control_failed` would therefore fire even though no person had accepted a risk or attested to anything. To avoid those alerts, add a condition on the actor of the `org_security_control_attestation_updated` activity: `actor.type != "system_actor"`.